Beyond its `type`, a browser use or computer use toolset entry in the Claude Messages API can adjust individual members, set a prompt-cache breakpoint and restrict callers. The optional fields for those jobs are `configs`, `cache_control` and `allowed_callers`. An entry using the first two looks like `{"type": "browser_toolset_20260801", "configs": {"javascript_exec": {"enabled": true}}, "cache_control": {"type": "ephemeral"}}`. The third can hold nothing but `["direct"]`: programmatic tool calling is unsupported, and a code execution caller causes an `invalid_request_error`.